The effort parameter is the control for thinking depth on Claude Opus 5.5. On the Claude API its default value for this model is `medium`. It works together with adaptive thinking, in which the model decides how much to think, steered by effort. Claude Opus 5.5 keeps adaptive thinking always on, and there is no way to turn it off.